`repository_id` and `repository_owner_id` are claims that an `anthropic_federation_rule` for GitHub Actions can match in the Anthropic Terraform provider on the Claude API. Each takes a string that holds a numeric ID, one for the repository and one for its owner. The command below prints both, repository first and owner second. Replace `example-org/research-agents` with your repository's full name.

```bash
gh api repos/example-org/research-agents --jq '.id, .owner.id'
```